An operations director at a mid-sized metal fabricator wants one AI helper for her plant's recurring paperwork and analysis. Her team prices custom jobs from drawings, documents quality problems, chases machine failures and puts out figures every morning, and she would like a single starting point for all of it.

Claude for Manufacturing, the manufacturing plugin on the claude.com plugin marketplace, is aimed at that list. Its listing describes "Skills for the work a plant actually runs on" and names five kinds of work: joining the exports and systems into one dataset, quoting make-to-order jobs from drawings, writing nonconformances and 8Ds (two kinds of quality write-up), diagnosing breakdowns, and reporting the morning numbers.

To get it, she opens the plugin's marketplace page, selects "Add to Claude" to install it, and then asks Claude for the work she needs.